**Worked example: auditing one repository before December 14, 2026**

A team runs Claude Managed Agents (beta, header `managed-agents-2026-04-01`) with a `limited` cloud sandbox. All of its sandbox calls to the Claude API currently succeed, which proves little: the API accepts many restricted calls before December 14, 2026, so the team migrates ahead of that date.

**Find.** The team searches its repository, then the other files, agent prompts and deployments its sessions use, and checks vault credentials for API keys from any Claude organization.

```bash
grep -rnE 'ANTHROPIC_API_KEY|sk-ant-|claude_code/routines' .
grep -rnE 'ANTHROPIC_AUTH_TOKEN|ANTHROPIC_PROFILE|fdrl_' .
grep -rnE 'ANTHROPIC_ENVIRONMENT_KEY|ANTHROPIC_WORK_SECRET' .
```

The first line targets API keys and Claude Code routine tokens, the second access tokens, and the third self-hosted worker credentials. Three results matter: a contractor's API key, a token sent to a `/v1/claude_code/routines/` URL, and the team's own key.

**Check ownership.** Nobody tests the routine token, since a valid request would start a run. The routine's owner supplies the ID of the claude.ai organization it belongs to, which could also be read in claude.ai > Settings > Account after switching to that organization. It differs from the ID of the organization running the session, as does the contractor's, and neither is a trusted organization.

**List.** Every call using the contractor's key or the routine token goes on the list. So does one call made with the team's own key, because it is among the calls that fail with a key from any organization.

**Move, remove, verify.** The listed calls leave the sandbox, and each API key owned by another organization is removed from the places searched. A repeat of the search confirms that no listed call and no other organization's API key remains.